**Pre-Arrival Briefing: What to Leave Behind for Code with Claude 2026**

The Code of Conduct for Code with Claude 2026 (San Francisco, London and Tokyo) includes a list of prohibited items, grouped here by type.

- **Weapons and hazards:** weapons of any kind, replicas included; firearms or any device designed to launch a projectile; explosives, fireworks or hazardous materials; stun guns, Tasers, mace, pepper spray or similar devices; laser pointers or laser-equipped devices; aerosol containers such as spray paint or air horns.
- **Substances:** illegal substances or drug-related items, and alcohol that the venue did not sell or serve.
- **Demonstration and noise:** signs, banners, flags, handouts or materials intended for demonstration or distribution; megaphones, portable speakers, horns, whistles or other noise-making devices.
- **Fastening and restraint:** adhesives, including glue or bonding agents; handcuffs, zip ties, chains or other restraint-type items.
- **Things that fly, roll or inflate:** drones or unmanned aircraft; bicycles, skateboards, skates or motorized recreational devices; inflatable items such as balloons or beach balls. Accessibility mobility devices are permitted.
- **Offensive displays:** clothing or items showing offensive language or images.

Separate rules cover conduct on site. The Code treats possession of any illegal substance as unacceptable behavior, along with holding open alcohol containers outside designated areas or being excessively intoxicated. Smoking and vaping are unacceptable in areas not designated for them. The same list names destroying or vandalizing personal property, venue property or conference materials; any unlawful act or behavior that violates venue rules or staff instructions; and unauthorized photography, recording or streaming of sessions marked as confidential.